Take three Claude API accounts: a first that ran a conversation, a second that is linked to the first, and a third with no link to it. Part of the model's output from that conversation is usable in the first and second accounts and unusable in the third. That part is the set of thinking blocks, the `thinking` content blocks in assistant turns, when the model that produced them is Claude Haiku 5.5. The rule admits the producing account and its linked accounts only.